**Q: My Android app sends the user off to Zoom to authorize, and I need the PKCE verifier again when they come back. Where do I keep it in the meantime?**

Keep it in EncryptedSharedPreferences, which is what the Zoom plugin's PKCE (Proof Key for Code Exchange) guide uses on Android. The code verifier is the random string your app generates before authorization and must present, unchanged, at the token exchange. The guide's Kotlin example creates the encrypted preferences and writes the verifier under the key `"pkce_verifier"`:

```kotlin
val encryptedPrefs = EncryptedSharedPreferences.create(...)
encryptedPrefs.edit().putString("pkce_verifier", verifier).apply()
```

The guide leaves the arguments to `EncryptedSharedPreferences.create(...)` elided. It also warns against generating a new verifier at the callback, because a fresh one won't match the original challenge.